# How to Find the Zoom Commerce Endpoints for a Subscription Quote

These are the Zoom Commerce API endpoints that a Zoom Partner's integration can use around a subscription quote, as listed in the Commerce reference of the partner-built Zoom plugin (anthropics/knowledge-work-plugins). Each path is appended to the base URL `https://api.zoom.us/v2`. The steps show one possible order, and operation IDs appear in parentheses.

1. **Look up products.** Retrieve the Zoom Product Catalog with `POST /commerce/catalog` (`getOffers`). The method is POST even though the call retrieves data. For a single product or offer, call `GET /commerce/catalog/{offerId}` (`getOfferDetail`). The pricebook comes as a downloadable file from `GET /commerce/pricebooks` (`downloadPricebook`).
2. **Preview.** `POST /commerce/quote/preview` (`createQuotePreview`) previews delta quote metrics and subscriptions in a quote.
3. **Create.** `POST /commerce/quote` (`createQuote`) creates the subscription quote.
4. **Read quotes back.** `GET /commerce/quotes` (`getAllQuotes`) returns all of the partner's quotes, and `GET /commerce/quotes/{quoteReferenceId}` (`getQuoteDetails`) returns details by quote reference ID.
5. **Attach a PDF.** The Platform tag handles files for quotes and deal registrations. Upload with `POST /commerce/file` (`uploadFile`), get details of all associated files with `GET /commerce/files/{associatedReferenceId}/details` (`allFileDetails`), and download one with `GET /commerce/files/{documentReferenceId}`.
6. **Update.** `PATCH /commerce/quotes/{quoteReferenceId}` (`updateQuote`) changes the quote.
7. **Submit for provisioning.** `PATCH /commerce/quotes/{quoteReferenceId}/fulfillment` (`provisionQuote`) submits the quote.

With the base URL in place, the first and last requests read:

```
POST https://api.zoom.us/v2/commerce/catalog
PATCH https://api.zoom.us/v2/commerce/quotes/{quoteReferenceId}/fulfillment
```